`getZoomToken()` is the token function in the Zoom plugin's guide "Backend Automation with Server-to-Server OAuth". It first looks in Redis (`client` is the Redis client) for the key `zoom_s2s_token`:

```javascript
let token = await client.get('zoom_s2s_token');
```

If nothing is cached, it requests a new token from Zoom and stores it with `setex`, using a time to live (TTL) of `expires_in - 10`:

```javascript
await client.setex('zoom_s2s_token', response.data.expires_in - 10, token);
```

That TTL leaves a 10-second buffer before the token's actual expiration.